**While it migrates a database schema, Claude Sonnet 5 posts updates to our users, but they leave out what we care about, like which table it's on. How can I shape those messages?**

Put an explicit description of the update in your prompt and give examples of it. That is the remedy whenever Claude Sonnet 5's user-facing progress updates are poorly calibrated to a use case, whether the trouble is their length or their contents. For your migration agent:

```text
Keep each progress update to one sentence that names the current table and the next step.
Example: "Finished the invoices table; starting on payments."
```

Claude Sonnet 5 already provides regular updates during long agentic runs, so the prompt's job here is to define what an update should look like.